Twenty minutes after sending a test request charged to a retailer, the developer of a product-description generator sees nothing new in their own Console. Later the request count rises while the spend figure stays flat, and they suspect a bug.

Both observations match how the Claude Console reports Linked billing, the Claude Platform OAuth beta in which an app bills requests to a customer's Claude organization. The operator's User profiles page, at `https://platform.claude.com/customers/user-profiles`, updates about once an hour, and an individual request can take a few hours to show.

When a customer-billed request does arrive, **Requests** and **Tokens** include it, and **Your spend** excludes it because the retailer paid. For quicker evidence, the test customer's Linked platforms page shows the app's spend this month against the cap within about a minute.